**I called `startVideo()` in my Zoom Video SDK app on Windows, expecting the other participants' video to appear. Isn't that what it does?**

No. Helpers control your own streams only, a rule the Zoom plugin's singleton hierarchy guide lists among its critical timing rules. The video helper's `startVideo()` starts your camera and `stopVideo()` stops it; neither acts on anyone else's. To see another participant, get their `IZoomVideoSDKUser` object and subscribe through their Canvas, which the SDK renders, or their Pipe, which delivers raw frames.

```cpp
sdk->getVideoHelper()->startVideo();  // Starts YOUR camera
sdk->getVideoHelper()->stopVideo();   // Stops YOUR camera

IZoomVideoSDKUser* remoteUser = ...;
remoteUser->GetVideoCanvas()->subscribeWithView(hwnd, ...);
```